**Q: Claude Code feels slow to start in my automation. Any way to see how long each part of startup takes?**

Set `CLAUDE_CODE_EMIT_STARTUP_TIMING` to `1`. Claude Code then attaches a `startup_timing` object to the first `init` message it emits, and that object lists durations for each startup phase. Two conditions apply. You need Claude Code v2.1.274 or later, and you must be running either through the Agent SDK or from the CLI with `--print`, `--output-format stream-json`, and `--verbose` together.

```bash
export CLAUDE_CODE_EMIT_STARTUP_TIMING=1
claude --print --output-format stream-json --verbose
```

Read `startup_timing` from that first `init` message to see which phase takes longest.